**Async tools in the PHP SDK: since when, and what identifiers came with them?**

Async tools landed in the Anthropic PHP SDK (anthropic-sdk-php) in version 1.19.0 on 2026-12-09. Three pieces came with them: a `status` field on tool results, a tool named `wait_20261101`, and `capabilities.async_tools`. That release also extended Claude Managed Agents in two ways. Sessions and deployments gained `async_tools`, and custom tools gained `permission_policy`. Note that `capabilities.async_tools` and the Managed Agents `async_tools` on sessions and deployments are separate additions with similar names. Any of these needs 1.19.0 or a newer version of the PHP library.